The moment a customer joined a platform can be stated on that customer's Claude API user profile (beta). For an individual end-user (an `application` profile) the moment is the sign-up, and for a company receiving resold Claude access (a `passthrough` profile) it is the point when the company became a customer. A full RFC 3339 timestamp is required, and a time more than 1 minute ahead of now is not allowed. The field for this is `onboarded_at`, sent inside `external_user_details` in `POST /v1/user_profiles`.